A community manager at a board-game publisher wants to open the company's Slack bot to a channel full of volunteers, and she asks whether a stranger could trick it. In the Slack × Claude Managed Agents bridge from Anthropic's claude-quickstarts repository, message text counts as untrusted input, since the prompt is whatever a Slack user typed. The agent holds the full toolset, including `bash` and web fetch, under `always_allow`. Its sandbox has unrestricted egress, and no person approves any step.

The bridge does take one precaution: `src/agent.ts` puts the message inside `<slack_message>` tags, and the system prompt tells the agent to treat tagged text as data. According to the quickstart's `skill.md` setup guide, this lowers the odds that an injected instruction gets followed but does not remove them. She should assume a hostile message may sometimes succeed.